Minutes after a newspaper connects its fact-checking repository to Claude, the newsroom's setup checklist ticks "first import complete", because a finish time is present. No import has run yet.

The checklist is misreading `last_sync_ended_at` on the marketplace (collection of plugins) returned by the Plugins API for Claude Enterprise organizations. For a connected repository that has not synchronized yet, the field holds the moment the marketplace was created. After that, it records when the latest attempt finished, whether the attempt worked or failed. The outcome itself is in `sync_status`, so the checklist should look there for `success`.

The neighboring field needs similar care. `last_sync_read_sha` is the commit that the last synchronization read from the repository. The plugin versions being served to members did not necessarily come from that commit, so the checklist should not label it as the live commit.